Without an SDK, plain HTTP requests can inspect and control the work queue from which self-hosted Claude Managed Agents workers claim their work. Send them from a machine other than the worker host, because they authenticate with `x-api-key`, and an organization-scoped key on that host would be exposed to the agent's tool calls. Include the `managed-agents-2026-04-01` beta header as well. A single work item is stopped with `POST /v1/environments/{id}/work/{work_id}/stop`, and the queue's statistics come from `GET /v1/environments/{id}/work/stats`.